**Q: In the Zoom Video SDK Linux sample, I read the GLib timeout callback as: return `TRUE` to keep polling, return `FALSE` once the bot has stopped. Did I get that right?**

You did. The callback in the Zoom plugin's session-join example asks the `BotDelegate`, the bot's SDK event listener, whether it is still running. If `isRunning()` is false, it quits the GLib main loop with `g_main_loop_quit(g_loop)` and returns `FALSE`, which removes the timeout source. In every other case it returns `TRUE` so the check continues:

```cpp
static gboolean glib_timeout_callback(gpointer data) {
    BotDelegate* del = static_cast<BotDelegate*>(data);
    if (!del->isRunning()) {
        g_main_loop_quit(g_loop);
        return FALSE;  // Remove this timeout source
    }
    return TRUE;  // Keep checking
}
```